A bank's privacy attorney hears that a rule he follows has been amended and wants to see where the bank's documents and habits now fall short. He also suspects that a year of individual reviews has wandered away from the written policy.

Anthropic's Claude for Legal answers these separately in its `privacy-legal` plugin. Privacy Reg Gap Checker diffs a new or changed regulation against current privacy policy and practice:

```
/privacy-legal:reg-gap-analysis
```

Privacy Policy Monitor looks inward. It sweeps saved PIAs (Privacy Impact Assessments), DPA (data processing agreement) reviews and triage results for policy drift:

```
/privacy-legal:policy-monitor
```

The first starts from a regulation, the second from the team's own saved work. Any characterization of regulatory guidance is an aid to his analysis and does not state Anthropic's view of the law.